When debugging Go code that calls the Claude API through the Anthropic Go SDK, one request option is offered as an aid. Like other values from the `option` package, it can follow the params on the single call under investigation. That option is `option.WithDebugLog`, called with `nil`:

```go
// params is an anthropic.MessageNewParams value
message, err := client.Messages.New(context.TODO(), params,
	option.WithDebugLog(nil),
)
```